In a message thread, a beta feature of the Claude Messages API that holds a conversation on the server for a short time, `system` and `tools` belong to the opening request alone. That request is the one marked `"thread": {"type": "create"}`. Any `cache_control` placed on the system prompt or on tool definitions travels with them and is likewise sent once. Later continue requests omit both fields. Every request still carries the `message-threads-2026-08-12` beta header.

```json
{
  "model": "claude-opus-5-6",
  "max_tokens": 16000,
  "system": "You are a support agent for Acme. Keep replies short.",
  "messages": [{"role": "user", "content": "Hi! I have a question about an order."}],
  "thread": {"type": "create"}
}
```